**Q: My understanding is that Claude Code's agents-md mod makes `AGENTS.md` behave identically to `CLAUDE.md`. Can I treat the two as interchangeable?**

Not completely. The agents-md mod, a plugin built into Claude Code, loads `AGENTS.md` as project instructions, but its README lists seven places where that handling still differs from how the engine handles `CLAUDE.md`. They concern nested attachment triggers, compaction, symlinked paths, `--add-dir`, `/memory` and the `#` shortcut, external imports, and subagents. All seven apply only to the two values of the `instructionFiles` option that load `AGENTS.md`: `claude-md-or-agents-md` (the default) and `claude-md-and-agents-md`. According to the README, each difference is a loader fact that a plugin cannot reach through the events it has today.